**Finding conversation files on a Claude for Government workstation**

To locate a user's Claude Desktop conversations on a workstation in a Claude for Government deployment, check two places. Code session transcripts are under the home directory in `~/.claude/projects`, a folder that belongs to Claude Code. Other conversation content is in a folder named `Claude-3p`: a Linux machine has it at `~/.config/Claude-3p`, a Mac at `~/Library/Application Support/Claude-3p`, and a Windows PC at `%LOCALAPPDATA%\Claude-3p`. That `Claude-3p` folder is called the application data directory.